Which of an agent's tool requests is my program supposed to carry out? A community theater's volunteer asks this while wiring a rehearsal scheduler to Claude Managed Agents in Python, on a session created with async tools. The reference client executes code only for `agent.custom_tool_use` events. For `agent.tool_use` and `agent.mcp_tool_use`, its sole job is sending a confirmation, and only when `evaluated_permission` is `ask`.

```python
is_custom = event.type == "agent.custom_tool_use"
if event.evaluated_permission == "ask":
    if is_custom:
        asked[event.id] = event  # runs after the confirmation is echoed
    threading.Thread(target=confirm, args=(event,), daemon=True).start()
elif event.evaluated_permission == "allow" and is_custom:
    threading.Thread(target=run, args=(event,)).start()
elif is_custom and event.evaluated_permission != "deny":
    raise RuntimeError(f"Not running {event.id}: its permission is {event.evaluated_permission}")
```

Here `confirm` sends the allow or deny decision and `run` executes the tool. A denied call is skipped. A custom call with any permission other than `allow`, `ask` or `deny` raises the `RuntimeError` and never runs.